**Running a guard program without a shell in Claude Code hooks on Windows**

A guard hook that only launches one `.exe` needs no shell. In Claude Code on Windows without Git Bash, name the executable in `command` and list its arguments in `args`, and Claude Code starts it directly; this is called exec form. The advice doesn't cover `.bat` or `.cmd` files. A missing, failing, or timed-out program can then let the call through, so add `"onFailure": "block"`, which requires v2.1.295 or later.

```json
{"type": "command", "command": "C:\\Tools\\guard.exe", "args": [], "onFailure": "block"}
```